**Cross-session `SendMessage` and `ListAgents`**

Cross-session `SendMessage` was added in Claude Code 2.1.224. With it, one session of Claude Code, Anthropic's agentic coding tool, can send a message to another session, and the two may be on any of the user's machines. Its companion is `ListAgents`, which discovers the sessions available to be messaged. The 2.1.224 release lists the feature for macOS and Linux.